In a single reply, a ski-resort maintenance planner on `claude-haiku-5-5` asks for lift logs, a parts count and a forecast. The developer joins the three outputs into one string and then wants to remind the model to seek planning advice.

For the advisor tool (beta, Messages API, header `advisor-tool-2026-03-01`), in which an executor model consults a stronger advisor model, the loop returns one `tool_result` block per `tool_use` block, matched by ID. In Python:

```python
results = [
    {
        "type": "tool_result",
        "tool_use_id": block.id,
        "content": "Replace with your tool output.",
    }
    for block in response.content
    if block.type == "tool_use"
]
if results:
    messages.append({"role": "user", "content": results})
```

All three blocks travel in one user message. The filter on `tool_use` skips the advisor's `server_tool_use` block, which the API runs itself. The reminder, called the nudge, is appended afterward as a separate user message when the advisor has not yet been called.